**Identity and reach in the Claude API's token-based methods**

Three of the ways to authenticate to the Claude API from a Claude Console organization avoid API keys altogether. CLI sign-in, Workload Identity Federation, and App Attest each supply code with a short-lived access token for one workspace in the organization. A Developer API key is a secret that someone creates and sends with each request; with these three methods, nothing has to be created, copied, or rotated. They differ in where the code runs and in what the token represents.

*CLI sign-in* belongs on a developer's own computer. The developer signs in with the `ant` CLI, and the resulting calls are made as that person, within one workspace.

*Workload Identity Federation* serves code in CI or on a server or cluster, provided an identity provider is available. An identity provider is a service that gives a workload a signed token stating what it is; GitHub Actions, AWS, Google Cloud, and Kubernetes all do this. The code acts as a service account, a named non-human identity in the organization, and is limited to one workspace.

*App Attest* is for an iOS or macOS app that calls Claude straight from the device. Its reach is Messages and token counting in one workspace.

All three are credentials for calling Claude, for example to send a message. Managing the organization is a separate matter with separate credentials: inviting members or reading usage is done with Admin API keys and tokens. The separation also runs the other way, since an Admin API key can't call Claude.